**Questions and answers: `instructions` and `reply_mode` in a Claude Tag Slack workspace**

These answers concern `anthropic_beta_claude_tag_slack_workspace`, a data source in the public beta Anthropic Terraform provider that reads a connected Slack workspace's Claude Tag settings.

*Which settings have a recorded origin?*
All six do. The read-only `sources` block has a member for `model`, `enabled`, `guest_policy`, `environment_id`, `reply_mode` and `instructions`, and each one names the settings level behind that setting's value in the `settings` block.

*Why does `sources.instructions` have a different type?*
Several levels can contribute to Claude's instructions at once, since their text is joined. `sources.instructions` is therefore an Attributes List, while the other five members are single Attributes.

*In what order are the contributing levels listed?*
The broadest level comes first, and the list follows the order in which the levels' text is joined to form `instructions`.

*What does an empty list mean?*
No settings level contributes any text to `instructions`.

*What does `sources.reply_mode` report?*
A reply mode describes how Claude takes part in a channel, and its members under `settings.reply_mode` are `always_awake`, `automatic`, `mention_only` and `thread`. The origin is the channel when the channel stores one. If the optional `include_inherited` argument is `true` and nothing is stored, `sources.reply_mode` is `default`.

*Can a workspace hold a reply mode of its own?*
It cannot. Only a channel stores one and no level passes one on, so `settings.reply_mode` is always null on a workspace.